**Building a browser video app with a custom interface on Zoom**

A developer who wants a browser video application with their own UI, their own branding and their own user experience, while relying on Zoom's infrastructure underneath, is describing the job of the Zoom Video SDK for Web. This is how the SDK is characterized in the Video SDK for Web reference that ships with the Zoom plugin for Claude. The plugin is partner-built and lives in the anthropics/knowledge-work-plugins repository on GitHub.